**Code review: a service built on Claude Managed Agents**

The service under review creates sessions, edits agents, watches resources and lists the contents of a memory store. The reviewer left four comments.

**1. Session start uses two requests.** The service calls `POST /v1/sessions` and then sends the first user message in a send-events request. One call is enough. Put the message in `initial_events` on session creation, which takes as many as 50 `user.message` and `user.define_outcome` events. A non-empty list kicks off the agent loop immediately.

**2. Agent updates omit `version`.** That is valid, since the field became optional on July 22, 2026, but an update without it is applied unconditionally. Two operators edit these agents, so supply `version` and handle the 409 error that a mismatch returns.

**3. A timer polls environments and memory stores for lifecycle changes.** Webhooks now report these. There are four `environment.*` event types and three `memory_store.*` event types, and subscribing to them removes the need for the polling loop.

**4. The memory listing breaks the header's rules.** The request reads:

```
GET /v1/memory_stores/{memory_store_id}/memories?path_prefix=notes&depth=2
anthropic-beta: agent-memory-2026-07-22
```

With this beta header, `depth=2` returns a 400 error, because only `0`, `1` or omission is accepted. The prefix also needs a trailing `/`, and it is compared against whole path segments, with no substring matching. A corrected request is:

```
GET /v1/memory_stores/{memory_store_id}/memories?path_prefix=notes/&depth=1
anthropic-beta: agent-memory-2026-07-22
```

Do not add `order_by` or `order` to control sorting. Both are ignored under this header, and results arrive in a stable order that the server defines.